**Q: Claude Code with Bedrock Mantle: supported? How do I switch it on?**

Support for Amazon Bedrock powered by Mantle arrived in Claude Code 2.1.94. You enable it by setting one environment variable:

```bash
CLAUDE_CODE_USE_MANTLE=1
```

The variable's name is `CLAUDE_CODE_USE_MANTLE` and the value to give it is `1`. The changelog entry for that release says: "Added support for Amazon Bedrock powered by Mantle, set `CLAUDE_CODE_USE_MANTLE=1`". Since 2.1.94 is the version that added the support, use that version of Claude Code or a later one.